**Worked example: totalling tokens for one agent turn and one SDK-only request**

Suppose an observability platform holds these OpenTelemetry spans from Claude traffic. The numbers are made up.

| Span | Input | Output |
| --- | --- | --- |
| `anthropic.model_request` (A) | 4,000 | 300 |
| `anthropic.model_request` (B) | 5,000 | 200 |
| B again, same trace ID and span ID | 5,000 | 200 |
| `anthropic.session.outcome_evaluation` | 2,000 | 100 |
| `anthropic.messages.create`, kind `CLIENT` | 1,500 | 50 |

The columns are `gen_ai.usage.input_tokens` and `gen_ai.usage.output_tokens`. The first four rows sit inside a Claude Managed Agents `anthropic.session.turn` span. A turn contains a span per model request, per outcome evaluation, and per tool that the API runs (with exceptions listed in the tool span reference), and it may nest a turn from another thread. The last row is an Anthropic SDK span for a Messages API request that has no API spans.

1. Drop the repeat of B. A retried delivery can send a span again, and this platform doesn't remove duplicates.
2. Among API spans, sum only `anthropic.model_request`, `anthropic.compaction` and `anthropic.session.outcome_evaluation`, because a request's tokens can be on several spans. The turn gives 11,000 input and 600 output.
3. Add the `CLIENT` span, which counts only because its request has no API spans. The totals become 12,500 and 650.
4. Had the API compacted that request's context, its `anthropic.usage.compaction.input_tokens` and `anthropic.usage.compaction.output_tokens` would be added too.
5. Add nothing for caching. If 3,500 of B's tokens were read from the prompt cache, they are already within its 5,000, as cache writes would be.